For a year, a hotel booking chatbot ran on the Python `AnthropicBedrock` client, and nobody on the team ever configured a region. After the team swaps in `AnthropicAWS`, the client for Claude Platform on AWS, the service fails at startup even though the workspace ID is set.

The old setup worked because `AnthropicBedrock` falls back to `us-east-1` when no region is given. Claude Platform on AWS, the Anthropic-operated route to Claude through AWS, has no such fallback. The region is required, and a missing one throws while the client is being constructed.

The fix is to state the region explicitly, either through the `AWS_REGION` environment variable or as a constructor argument. To name the region the team had been getting implicitly, the setting is:

```bash
export AWS_REGION=us-east-1
```

With that variable set next to `ANTHROPIC_AWS_WORKSPACE_ID`, `AnthropicAWS()` has both required values.